**The structure of an effective spend limit row**

The Anthropic Terraform provider, installed from the address `anthropics/anthropic`, is public beta pre-release software in which breaking changes may occur. Its data source `anthropic_beta_effective_spend_limits` produces a read-only `items` list whose rows give an organization member's effective spend limit and spend so far for a period.

A row has nine attributes, all read-only. Five are strings: `amount`, `currency`, `period`, `period_to_date_spend` and `spend_limit_id`. The other four, `actor`, `auto_raise`, `scope` and `source`, hold nested attributes.

The `actor` attribute has two nested attributes. One is `scoped_api_key_actor`, which contains `scoped_api_key_id`. The other is `user_actor`, which contains `user_id` (the user's tagged ID), `email_address`, `name` (the current display name) and `deleted`. The Boolean `deleted` is true only when the underlying account has been deleted. Both `email_address` and `name` are null when the account is unavailable or has been deleted, and `name` has a third null case, an account with no name set.

Seven nested attributes sit under `scope`: `organization`, `organization_service`, `rbac_group`, `seat_tier`, `usage_tier`, `user` and `workspace`.

The `auto_raise` attribute depends on two of its neighbors in the row. It repeats the `auto_raise` of the limit identified by `spend_limit_id`, and it stays `null` unless `source` is the member's own per-user limit, of type `user`, and that limit has an automatic raise. A member whose effective limit comes from any other kind of `source` therefore shows a `null` there.